A travel-planning chat product built on the Claude API loads thirty tool schemas at the start of every conversation. The developer wants Claude to fetch tool descriptions only when needed, but the product manager asks what that does to response time.

The Claude Platform feature in question is tool search, and it has a clear trade-off. Tools marked with `defer_loading: true` stay out of the context window, and Claude finds them through a tool search tool added to the request. Looking up a tool takes one extra turn, which adds a small amount of latency. In return, baseline context usage, the space taken before any real work starts, falls by a large amount.

For the travel product, a hotel question would involve a lookup turn before the hotel tool is called, without thirty schemas occupying context from the outset.